A travel agency's trip-planning assistant shows an agent's progress in the browser. After a network blip, the backend opens a new connection and carries on without errors, but the itinerary panel has gaps: steps the agent took during the outage never show up.

The assistant runs on Claude Managed Agents, where a session's events arrive over server-sent events (SSE). That stream has no replay. When the connection drops mid-session and the client simply calls `client.beta.sessions.events.stream(session.id)` again in the TypeScript SDK, the new stream begins from "now". Every event emitted during the gap is missed, and nothing signals the loss.

The fix is to recover the gap from history. On reconnect, fetch all of the session's events with `client.beta.sessions.events.list(session.id)` before reading the live stream, then use event IDs to avoid handling an event twice.